**Do cosmetic latency changes really need testing?**

*Experienced team here. Streaming, the thinking display option and streaming tool inputs early all look like presentation tweaks on the Claude API. Can we merge them without a quality run?*

Run the eval anyway. You're right about their nature: streaming, the thinking `display` field and eager input streaming (showing a tool's input while the model is still writing it) change how long the wait feels more than how long it is. That doesn't exempt them. Every kind of latency lever on the Claude API goes through the eval, meaning the quality check for your task, and these three are treated the same way. Pair that run with timings: measure when the user first sees anything, and keep time to first text and time to finish beside it.